**Q: What does Claude Code do when my Team login expires or the machine switches accounts?**

Claude Code 2.1.340 changed both cases. When a Team or Enterprise login expires, Claude Code now usually stops instead of continuing on a saved Console sign-in. The changelog says "usually", so stopping is the typical outcome rather than a guarantee.

Account switches affect Remote Control. It now stops when the computer signs in to a different account. In the desktop app, Remote Control also starts without earlier messages that belong to another account.